**What type does Retrieve a Memory return, and what does it actually represent?**

A successful call to the Claude API's beta Retrieve a Memory endpoint gives you a `BetaManagedAgentsMemory` object. That object stands for a single memory: a text document located at a path inside a memory store. In the JSON, the location appears in `path`, the text appears in `content`, the owning store appears in `memory_store_id`, and `type` is `"memory"`. Retrieve operations default to `view=full`, so `content` is filled in unless you send `view=basic`, in which case it is `null`. The request itself is `GET /v1/memory_stores/{memory_store_id}/memories/{memory_id}`.